**New here and working through the Claude with Amazon Bedrock course. Which tools does the finished reminder project end up with? I lost track.**

There are three. The Python reminder project in Claude Academy's "Claude with Amazon Bedrock" course gives Claude these functions to call:

- `get_current_datetime` returns the current date and time.
- `add_duration_to_datetime` does date arithmetic, adding a span of time to a date.
- `set_reminder` creates the reminder, although the provided version only prints output.

You get one tool working first and then add `add_duration_to_datetime` and `set_reminder` to complete the project. The implementations and JSON schemas of those last two come ready-made in the notebook's earlier code cells, so you only need to connect them.